**I want to count how many custom tool results my client delivered by tallying `user.custom_tool_result` events. Accurate in a Claude Managed Agents session with async tools?**

That tally can run high. In Claude Managed Agents (beta) with async tools, three parties can produce `user.custom_tool_result`: your client, the server when it closes a call (at an interrupt, for example), and a script that the agent wrote.

Order settles only one case. When a call's result appears before you send yours, someone else wrote it. When it appears after you send yours, the call ID doesn't show who the author was, so a matching ID isn't proof that your result is the one on the stream. A call has at most one result event on the stream of the thread that made it.